**If a request in a Claude message thread succeeds and I get my reply, the turn is saved on the server, right?**

Not necessarily, and the response won't tell you either way. Message threads are a best-effort beta feature of the Claude Messages API. Two examples of turns that aren't stored: one written by a fallback model, and one that ends in a tool call cut off by `max_tokens`. The problem shows up on the following continue request, which returns a 404 `thread_not_found`.

That makes your application the source of truth. Record every message yourself, Claude's replies included, and write the replay path from day one: a new create request with the full conversation, `system` and `tools`.